Streaming event types in the Claude API count as an enum-like output value, that is, an output taken from a set of named variants. Anthropic may add variants to such values within an API version, so the set of event types can grow while a client keeps sending the same `anthropic-version` header. The broader assurance is that Anthropic generally will not break usage that follows the documented API reference.